The Zoom Probe SDK is a diagnostic tool that does its work before real-time media starts. The probe-sdk skill in the Zoom plugin, a partner-built Claude plugin in the anthropics/knowledge-work-plugins GitHub repository, states its purpose as answering a single question: `Can this user/device/network support an acceptable experience?` The question has three subjects, namely the user, the device and the network.